**The ZoomInfo plugin for Claude: an overview**

Among the plugins in the Claude plugin marketplace on claude.com is one for ZoomInfo, aimed at business-to-business (B2B) sales. It lets Claude search companies and contacts, enrich leads, find lookalikes, and get AI-ranked contact recommendations. Pre-built skills chain several ZoomInfo tools together into complete B2B sales workflows.

The listing introduces the plugin through GTM AI, which it calls "the agent-native interface to ZoomInfo." GTM stands for go-to-market. By the listing's account, the connection gives Claude "verified intelligence on 100M+ companies and 600M+ contacts," so that real go-to-market work can be run from a single prompt.

A second claim concerns where answers come from. The listing says that Claude works from ZoomInfo's resolved context graph, and that answers are therefore grounded in the user's "live B2B reality, not generic guesses."

Claude orchestrates the individual ZoomInfo tools, in the listing's description, the way the user would. Those tools perform five kinds of operation:

1. **Search** covers both companies and contacts.
2. **Enrichment** adds firmographics (descriptive data about a company) and verified contact details to either a company or a contact.
3. **Lookalike discovery** relies on machine learning (ML) similarity matching.
4. **Signal surfacing** brings up buyer intent and real-world business scoops.
5. **Contact recommendations** come back ranked by AI.